# How to keep only Code in Claude Desktop on 3P

Unified Claude is the single **Claude** tab for chats and tasks in Claude Desktop on third-party platforms (3P). Current versions turn it on by default, because they read an unset `desktopHome` key as `standard` when they start. That default turns on chats and tasks even if `chatTabEnabled`, `chatAdvancedFileAnalysisEnabled`, or `coworkTabEnabled` is `false`. Since December 17, 2026, this also covers configurations that used those keys to leave only Code on. To keep only Code, follow the path for your deployment.

**Enterprise Admin Console.** If your settings left only Code on, the console sets `desktopHome` to `off` for you. To control the feature yourself, open **Organization settings**, go to the **Capabilities** page under **Desktop 3P**, and find the **Unified Claude** switch under **Allowed surfaces**.

**MDM profile.** Set the key to `off`, which turns off the Claude tab:

```json
{
  "desktopHome": "off"
}
```

**Bootstrap server.** Put the same key and value in your bootstrap response. Setting it in the MDM profile alone is not enough: once Claude Desktop gets a bootstrap response, it ignores `desktopHome` in the MDM profile, even when the response leaves the key out.

To bring the Claude tab back later, set `desktopHome` to `standard`. That value also turns on Unified Claude in earlier versions of Claude Desktop. Type it exactly, since Claude Desktop reads any value it doesn't recognize, such as `Standard`, as `off`.